**Installing a Claude Desktop package you already downloaded**

With the Claude desktop app's `.deb` file saved on an Ubuntu or Debian machine (Linux support is in beta), there are two ways to install it. One is graphical: open the file in a software installer, GNOME Software for example. The other uses a terminal in the file's own directory and runs `sudo apt install ./claude-desktop_*.deb`.

An unfinished download or the wrong working directory can leave the pattern with nothing to match, and apt then reports `E: Unsupported file ./claude-desktop_*.deb given on commandline`. Verify that the file finished downloading, switch to its directory, and retry.